By default, the `tax-prep` skill in Anthropic's small-business plugin produces a visual artifact: the cover of the accountant packet, rendered as an HTML page in the house style. The page opens with the not-tax-advice line. The estimate appears as the lead stat tile together with its due date, and the page also carries the assumptions table and the accountant checklist laid out as rows. The documents inside the packet keep their own formats.